`CLAUDE-SECURITY-REVISION-<sha12>.json` is the revision stamp that the Claude Security plugin for Claude Code writes with each scan's results. It records which commit was scanned, at what effort, the severity counts, and how thoroughly the run was verified. When uncommitted changes were part of the scanned tree, the filename carries `-dirty`, so a report is always tied to the code it describes.